**Q: How do I see what rate limits one of my Claude API workspaces has?**

Call the List Workspace Rate Limits endpoint of the Claude API. It is a `GET` request, and the workspace's ID goes in the path in place of `{workspace_id}`:

```
GET /v1/organizations/workspaces/{workspace_id}/rate_limits
```

This endpoint lists the rate limits of that workspace. Changing them is the job of a separate endpoint, Set Workspace Rate Limits, which is a `POST` to `/v1/organizations/workspaces/{workspace_id}/rate_limits/{rate_limit_id}` and sets or clears rate-limit overrides for one rate-limit group in the workspace. For viewing the limits, the `GET` call ending in `/rate_limits` is the one to use.